**Sorting user profiles by name and paging rate limits in Ruby**

To get the user profile list sorted by name from Anthropic's Ruby SDK, use `order_by=name`. That option shipped on 2026-09-01, in the same release that put `external_user_onboarded_at` on user profiles. Organization administrators received two changes that day too: organization rate limit list endpoints became paginated, and the Admin API's organization compliance settings became supported. All four came with anthropic-sdk-ruby 1.68.0.